`GET /v1/compliance/apps/sessions/local/{session_id}` retrieves one local session's metadata, and it is one of two places to look up the email address behind a transcript. The other is the local session list endpoint. Both belong to the Claude Compliance API, available to Claude Enterprise organizations for sessions on users' machines. Match on `user.id`. The lookup is needed because the messages endpoint resolves no email addresses: its `user.email_address` is always `null`, and that value doesn't indicate a deleted account.